Task 5 of the initiating-coverage skill, from Anthropic's anthropics/financial-services repository, gives each report section a minimum and a target word count. For the eight sections not marked critical, the minimum/target pairs are Investment Summary 500/700, Investment Thesis 800/1,200, Risk Factors 600/900, Company Description 800/1,200, Management Bios 1,000/1,400, Products & Services 700/1,000, Financial Analysis 1,200/1,800 and Valuation Methodology 800/1,200.